The listing for Astronomer Data Agents, a Claude plugin for Apache Airflow and Astronomer, suggests six prompts to try. Three of them are "Write a DAG that loads CSV files from S3 into Snowflake on a daily schedule", "Migrate my Airflow 2 DAGs to Airflow 3", and "Set up a new Astro project and deploy it locally". A DAG is Airflow's pipeline definition. The other three ask Claude to debug why a DAG failed, trace where a table gets its data, and profile a table and check its data quality.